**Fewer interruptions during hands-off work**

Andre, a platform engineer, uses auto mode in Claude Code so that he can step away, yet certain shell commands kept stopping to ask for approval. After updating, he saw fewer dialogs and wondered who was deciding in his place.

Claude Code 2.1.218 (July 22, 2026) handed several decisions to the auto-mode classifier, the component that judges actions in auto mode:

- In plan mode with auto, Bash commands that the static analyzer can't prove read-only no longer prompted. The classifier judged them.
- In auto mode, the dangerous-rm, background-`&` and suspicious-Windows-path checks no longer opened permission dialogs. The classifier adjudicated them.

The commands were still evaluated. What changed for Andre is that the classifier made these calls, so he should not expect a dialog for them in those modes.